**Deduplicating by URL swallowed my citations**

*We collapse citations that share a source URL, and now answers about two different sections of a guide show only one reference. What should the key be?*

Include the block range. When a `search_result` block in the Claude Messages API has several text blocks, every citation of it repeats the same `source`, `title` and `search_result_index`, because those fields describe the result as a whole. The passage is identified by `start_block_index` and `end_block_index` (exclusive), and `cited_text` holds its wording. In a three-block guide, the authentication passage is 0 to 1 and the rate limit passage is 1 to 2, while the URL is identical. A key made of `search_result_index` plus both block indices keeps different passages apart.